"We'll build the history viewer next quarter and load the old events then," says the ticket for a school bus routing assistant. The developer reading it uses Claude Models on Google Cloud (Anthropic managed) and wonders whether old events will be there to load.

They will be there only if recording was on when they happened. While the Compliance API is off, it records no activity events, and those events can't be recovered afterward. The viewer can wait, but the setting can't.

She opens the Claude Console for the Anthropic organization that setup created, goes to `platform.claude.com/data-controls/compliance`, and uses the **Compliance API** toggle. The setting changes other things too, so she reviews the Compliance API setup guidance first. When the viewer is built, it reads the Activity Feed through the API at the base URL without the workspace.